**Need concrete KPIs for Claude Cowork adoption and engagement. What should I track?**

Split them into two groups. To see whether people are using Claude Cowork, track activation rate (logged in / licensed), weekly actives by cohort, return rate (week-2 retention), and days from training to first real task. To see how deeply they use it, track sessions per active user, advanced-feature uptake (connectors, skills, plugins), champion-to-user touchpoints, and help-session participation. Champions are the enthusiastic adopters who help drive peer adoption on their teams. The first group exposes the gap between having access and having delegated a task, while the second shows whether users complete work or just chat. Both should improve week over week.